# A Conversation About an Old Claude Opus 4.5 Configuration

**Junior developer:** This support bot's config names `claude-opus-4-5`, but the test suite uses `claude-opus-4-5-20251101`. Is one of them wrong?

**Senior developer:** On the Claude API both refer to Claude Opus 4.5. The dated string is the model ID, and the short one is its alias. Other platforms have their own entries. Microsoft Foundry and Claude Platform on AWS use `claude-opus-4-5`. Claude Models on Google Cloud uses `claude-opus-4-5@20251101` when Google managed and `claude-opus-4-5-20251101` when Anthropic managed.

**Junior:** There is also a `budget_tokens` setting.

**Senior:** That is extended thinking, the manual mode that Opus 4.5 and other earlier models use. Current models use adaptive thinking, where the model decides how much to think and effort steers it. Opus 4.5 supports the effort parameter too, and its default on the Claude API is `high`.

**Junior:** The bot caches its long prompt. What does that cost?

**Senior:** Per million tokens on Opus 4.5, a 5-minute cache write is $6.25, a 1-hour write is $10, and a read is $0.50. Ordinary input is $5 and output is $25. Sending requests through the Batch API takes 50% off input and output.

**Junior:** Everything passes, so can we leave it alone?

**Senior:** It passes because a deprecated model still functions. Claude Opus 4.5 was released on November 24, 2025 and deprecated on November 23, 2026, so it is no longer recommended on the Claude API. Retirement follows on January 22, 2027, which is the date to put on the migration ticket.